Hunting for a rare gearbox, a salvage marketplace's assistant queries yard inventories, throws out the wrong model years, rewords the query and tries again. Later it shows the buyer a candidate part and must hear yes or no before placing a hold.

The hunt is agentic search and retrieval: iterative querying and result filtering make up most of the work. That is a strong fit for programmatic tool calling on the Claude API, where Claude calls your tools from code in a code execution container and discards poor matches before they enter its context. Enable it on the search tool with `"allowed_callers": ["code_execution_20260120"]`, include the code execution tool at that version or later, and use a supporting model such as `claude-opus-5-6`.

The hold step needs immediate user feedback between calls, which is a weak fit. Leave that tool direct-only by omitting `allowed_callers` or setting it to `["direct"]`.